How can a developer tell which OAuth scopes the current Claude API token in the `ant` CLI really has? The profile's configured `scope` value is an unreliable guide, since an edit to it applies only after a new login. The better check is to look at what the active token itself carries, and the command that displays this is `ant auth status`.